Approval letter templates in the Prior Authorization Review skill, part of the anthropics/healthcare repository, have three placeholders reserved for that letter type:

- `[AUTH_NUMBER]` holds the generated authorization number, for example PA-20251207-47392.
- `[VALID_FROM]` holds the authorization start date.
- `[VALID_THROUGH]` holds the authorization end date.

Both dates use the MM/DD/YYYY format, and the skill replaces all three tokens automatically.